`*.<your-tunnel-domain>` is the wildcard that a server certificate for an MCP tunnel in Claude Enterprise can carry as its Subject Alternative Name. This single entry covers all of the tunnel's routes, so the certificate doesn't have to name each route's hostname. The wildcard is one of two accepted forms: the other is a DNS name for every route's hostname. The requirement concerns only a server certificate that you issue yourself.